An app that categorizes household expenses returns a two-word label, yet each Claude API request takes a noticeable time. Reading the usage data, the developer sees that most of the output is thinking, the reasoning written before the answer.

When thinking dominates the output, the lever is a lower effort setting. Where turns differ, effort can be lowered per message: the app could use less for a plain grocery receipt and more for a question about splitting a mixed bill. Turning thinking off entirely is also a lever, and it is the steepest trade.

Either change is a direct trade of capability for speed, so the app's eval has to show that labels stayed correct. The developer also checks two timings, the typical wait and the slow tail, meaning the slowest tasks, before calling the change a win.